# Questions and answers: setting the advisor model in Claude Code

**What is being set?**
The advisor is a second, typically stronger model paired with the main model. You pick it, and Claude decides when to consult it, for example before committing to an approach, when stuck on a recurring error, or before declaring a task complete. The tool is deprecated and turns off in January 2027. It isn't available on Amazon Bedrock, Google Cloud's Agent Platform, or Microsoft Foundry.

**Which methods exist?**
There are three: the `/advisor` command for mid-session changes that are saved as your default, the `advisorModel` setting for a persistent default, and the `--advisor` flag for one session at launch. All of them need a main model that supports the advisor.

**What does the command do?**
With no arguments, `/advisor` opens a picker of available models. `/advisor opus` skips the picker, and the confirmation reads `Advisor set to` plus the model name. The selection is stored as `advisorModel` in user settings and persists across sessions, except in certain cases where it covers only the current session.

**Does it work without a terminal picker?**
Yes. In the Agent SDK, in the desktop app, over Remote Control, and in non-interactive mode with `-p`, pass a model to set the advisor or run `/advisor off` to turn it off.

**Can a default be set before any session opens?**
Yes, by adding this to the settings file:

```json
{
  "advisorModel": "opus"
}
```

**Does Fable need an extra step?**
On some plans it does. Fable as the advisor needs your consent to bill Fable usage to usage credits.